`--role="roles/claude.user"` is the flag value that lets a service account call Claude Models on Google Cloud (Anthropic managed) when you add an IAM policy binding with the gcloud CLI. The binding is made on the project, and `--member` identifies the service account with a `serviceAccount:` prefix:

```bash
gcloud projects add-iam-policy-binding my-project-id \
  --member="serviceAccount:my-app@my-project-id.iam.gserviceaccount.com" \
  --role="roles/claude.user"
```

Here `my-project-id` and the `my-app` address are example values that stand in for your own project ID and service account.